**Why the Claude Code chat panel in VS Code has two designs**

The chat panel and sessions list of the Claude Code VS Code extension can appear in either of two designs, so two installations may not look alike. For the default, the version that counts is the one installed first: people whose first install of the extension was version 2.1.339 or later, in an up-to-date VS Code desktop app, start with the setting turned on. The setting that decides the design is called **New Look**, found under the name `claudeCode.newLook`.